The `brand-review` skill of Anthropic's Marketing plugin (anthropics/knowledge-work-plugins) accepts the content to be reviewed in four forms. Text can be pasted directly into the conversation. It can be given as a file path or a knowledge base reference, for example a Notion page or a shared doc. A URL to a published page also works. Finally, several pieces can be submitted together for batch review.